# Code review: a custom tool handler that waits for idle

This Python SDK handler serves a Claude Managed Agents session (beta) that uses async tools. `calls` is the author's dictionary of stored `agent.custom_tool_use` events, and `call_tool` runs the tool locally.

```python
for event in stream:
    if event.type == "session.status_idle" and event.stop_reason.type == "requires_action":
        for event_id in event.stop_reason.event_ids:
            call = calls[event_id]
            client.beta.sessions.events.send(session.id, events=[{
                "type": "user.custom_tool_result",
                "custom_tool_use_id": event_id,
                "content": [{"type": "text", "text": call_tool(call.name, call.input)}],
            }])
```

**The trigger is wrong.** Async tools let the agent continue while a call waits, so the idle event can come much later or never, and `event_ids` can be incomplete. Respond to `agent.custom_tool_use` itself. A result for an allowed call can go out as soon as that event arrives. Without async tools, a `requires_action` idle event still follows and can be ignored.

**The tool can run twice.** More than one idle event can list a call. The server accepts a second result and gives it no effect, but `call_tool` would still execute again. Run each call once.

**Permission is never checked.** Besides the name and input, the event contains `evaluated_permission`. Run the tool directly on `"allow"`. On `"ask"`, send `{"type": "user.tool_confirmation", "tool_use_id": event.id, "result": "allow"}` or `"deny"`, and run the tool and return its result only if approved. After a denial, send no result, because the server answers the call.

**The loop has no exit.** Break on a `session.status_idle` whose `stop_reason.type` is not `requires_action`.

**The payload shape is right.** `custom_tool_use_id` holds the event's ID. It is `customToolUseId` in Java, `customToolUseID` in PHP and `CustomToolUseID` in C# and Go.